**I figured one action in Managed Agents equals one webhook about the thing I touched. Is that a safe model for my activity feed?**

No, because some changes spill over onto related resources:

- Archiving or deleting an agent can produce `deployment.archived`, since a deployment is archived either directly or as a result of its agent's archival or deletion.
- Archiving a vault produces `vault_credential.archived` for credentials, the same type you see when a credential is archived directly.
- Deleting a vault fires `vault.deleted` and also one `vault_credential.deleted` per credential in it. A vault with four credentials yields five events.

Your endpoint receives only the types it subscribes to, and deliveries are unordered, so the knock-on event may arrive before the one that caused it.